`PostToolUse` hooks were restricted for cloud scheduled tasks in Claude Code 2.1.323 (November 12, 2026). After that release, a `PostToolUse` hook coming from your own settings could no longer replace the plan in the result of `ExitPlanMode`. The change was stated for cloud scheduled tasks and for hooks defined in the user's own settings.